**Where resource data, caching hints and server identity appear in an MCP reply**

A client parsing the excerpt below finds the data in `contents`, where an item gives its `uri`, `mimeType` and `text`. Caching guidance sits in `ttlMs` and `cacheScope`, and `_meta` identifies the server by name and version.

```json
{
  "resultType": "complete",
  "contents": [
    {
      "uri": "calendar://events/2027-06",
      "mimeType": "application/json",
      "text": "{\"busy\":[{\"startDate\":\"2027-06-03\",\"endDate\":\"2027-06-04\"}]}"
    }
  ],
  "ttlMs": 60000,
  "cacheScope": "private",
  "_meta": {
    "io.modelcontextprotocol/serverInfo": { "name": "calendar-email-server", "version": "1.0.0" }
  }
}
```

This object is the `result` of an example `resources/read` call in Model Context Protocol (MCP) version 2026-07-28.